`agent_with_overrides` lets one session in Claude Managed Agents (beta) depart from the configuration of its agent. It is a form that the session's `agent` value can take, and it can override the model, the system prompt or the tools that are set on the agent object. Its reach ends with that session. The form does not replace agent creation, because a session still needs an existing agent; in the Anthropic Java SDK that agent comes from `client.beta().agents().create()`.